An alert rule that Samir wrote for a construction firm is supposed to fire when a file bearing a Microsoft Purview sensitivity label is added to a Claude project. It also fires on plain meeting notes that have no label at all.

His rule reads `purview_sensitivity_labels` on the `claude_project_document_uploaded` activity from the Compliance API feed (`GET /v1/compliance/activities`), and it tests only whether `type` is `found`. But `found` alone does not mean that the file had a label. In fact, `found` with an empty `labels` is the only answer meaning that no label was found in the file. A rule that looks for labeled files must test the entries of `labels`, not only `type`. In Python:

```python
p = activity.get("purview_sensitivity_labels")
labeled = bool(p) and p.get("type") == "found" and bool(p.get("labels"))
```

A match remains a signal to alert on rather than proof, because the values come from unsigned text inside the file.